A slogan brainstormer for small shops sends `"temperature": 0.7` to make wording more varied. After the team moves to a newer Claude API version, that formerly accepted value is rejected.

Validation of sampling parameters depends on the API version:

- On `2023-06-01`, an invalid `temperature` value returns 400. The value must be 0.0-1.0.
- On `2026-10-21`, any `temperature`, `top_p` or `top_k` returns 400, on every model.

On `2026-10-21` no value passes, so the parameter has to be deleted from the request.

The model matters as well. Claude Opus 5.6, Claude Sonnet 5.6, Claude Opus 5.5, Claude Opus 5, Fable 5/5.1/5.2, Opus 4.8 and Opus 4.7 have these three parameters removed, and sending one returns 400. The exception is Claude Sonnet 5.6, which can accept a default value before API version `2026-10-21`.